A startup CTO picks a data tool because all of its code is publicly readable, and she lists it alongside the company's other freely licensed components. Her counsel is not sure it belongs there.

Readable code does not settle the question under the `oss-review` skill in Anthropic's `ip-legal` plugin (anthropics/claude-for-legal). The skill tells Claude to flag non-OSI source-available licenses, meaning licenses that make the code available but are not OSI licenses. It names SSPL, BUSL, Commons Clause, Elastic License and fair-source, and it states: "these are not open source."

Counsel can run `/ip-legal:oss-review` with the package name. If the tool's license is one of those, Claude is instructed to flag it. Non-OSI is one of the six categories the skill uses, separate from permissive, weak copyleft, strong copyleft, public domain and unknown.